Technicians paste a full dishwasher service manual into a repair assistant on Claude Opus 5.6. When the app learns that a unit is the commercial variant, it must steer Claude without paying to process the manual again.

Pair prompt caching with a mid-conversation system message, a `role: "system"` entry inside `messages` on the Messages API. Put `cache_control` on the last block that is identical across requests. That can be the end of the top-level `system` field, the end of the tool definitions, or a stable spot in the history. Then append the instruction after it:

```json
[
  {
    "role": "user",
    "content": [
      { "type": "text", "text": "Manual: ...", "cache_control": { "type": "ephemeral" } }
    ]
  },
  { "role": "assistant", "content": "Which fault do you see?" },
  { "role": "user", "content": "It won't drain." },
  { "role": "system", "content": "This unit is the commercial variant." }
]
```

Sitting beyond the cached prefix, the message leaves the prefix hash alone, and the cache hits.